Traffic containing protected health information (PHI) has no place in Anthropic's customer-controlled storage program for companies that serve Claude to their own customers through Amazon Bedrock. Holding a Business Associate Agreement (BAA) with a cloud provider leaves that rule in force. Separately, a company that has signed a BAA with Anthropic cannot currently get the program for its organization on this platform. Both limits apply to Enterprise Frontier Safeguards (EFS).